**Reporting tabs, downloads and dismissed dialogs (Anthropic Python SDK)**

No member of the browser toolset answers a native dialog, so a driver that dismisses one records it as `BetaDialogDismissed(kind=..., message=...)`. That record joins opened tabs and downloads, which use the generated `BetaBrowserStateChange*Param` types, in the drained `state_changes` of a `BetaBrowserState`. The same object lists every open tab with `tab_id`, `title`, `url` and `active`. The SDK asks for this report after every call, even one that failed or was refused, by calling the driver's required `_browser_state(context)` method. Handle errors within that method, since one that escapes ends the run.